A hobbyist is building a terminal tool in Rust that organizes a large music collection. Claude should decide when to read a file's tags or list a folder, and the hobbyist hoped a helper would run those functions and feed the results back without extra code.

On Claude Platform that helper is the tool runner, a beta SDK feature that runs tools when Claude calls them, manages the request/response cycle and keeps conversation state. It ships in the Python, TypeScript, C#, Go, Java, PHP and Ruby SDKs. The Rust SDK has no tool runner.

The music organizer therefore uses the manual loop: its own Rust code handles each tool call, sends the tool result back to Claude and maintains the conversation. The manual loop is also the recommended choice in any language for human-in-the-loop approval, custom logging or conditional execution.